**Q: What comes back when updating compliance settings works?**

You get HTTP 200 and a `BetaComplianceSettings` object. Here is an example response from the Claude API's beta Update Compliance Settings endpoint, `POST /v1/organizations/compliance_settings`, after a request that set `state` to enabled:

```json
{
  "state": {
    "type": "enabled"
  },
  "type": "compliance_settings",
  "access_transparency": {
    "type": "disabled"
  }
}
```

The `state` field shows whether the Compliance API is enabled, and it always arrives as an object, even if your request used the string shorthand `"enabled"`. In this example the top-level `type` is `compliance_settings`, and `access_transparency` is a separate object whose `type` is `disabled`.